Checkly MCP, the official MCP (Model Context Protocol) server from Checkly listed in the Claude marketplace, provides five tools for status pages and their incidents:

- `list-status-pages`
- `get-status-page`
- `list-status-page-incidents`
- `get-status-page-incident`
- `create-status-page-incident`

Two of the tools are named for the status pages themselves and three for incidents. Four begin with `list` or `get`, and one begins with `create`.